NEXT-DIRECTIONS.md is the file where the launch-your-agent skill, a Claude Code skill for building on Claude Managed Agents, records anything that doesn't belong in v0, the agent's first version. The skill tells Claude to write each item in the moment, covering what it is, why it is deferred and how to do it. Items are slotted into numbered versions (v1, v2 and so on) so that the file reads as planned releases. Every deferral is tagged as not-possible, needs-credential or out-of-scope.